**Prefill limit: the last character can't be whitespace**

The Claude Messages API lets Claude 4.5 and earlier models continue a prefill, which is text placed in an `assistant` message at the end of `messages`. This works unless the model is retired on the platform in use. One limit concerns how the text ends: a prefill that ends with whitespace makes the API return a 400 error, and the error's `message` names the cause. The prefill below ends in an opening parenthesis, so it stays within the limit.

```python
{"role": "assistant", "content": "The answer is ("}
```